When Code Mode is on in Claude Code, Claude writes JavaScript, and one particular built-in tool runs it. A session with Code Mode off does not offer that tool at all, because its availability depends on the mode. The tool is named `REPL`. It differs from `Bash`, which executes shell commands in your environment, since `REPL` handles the JavaScript that comes out of Code Mode.